One maintainer is the minimum number of reviewers that a pull request needs before it can be merged into anthropics/anthropic-sdk-rust. The review has to come first and the merge afterward, and this holds for all pull requests to the repository. The requirement appears under the heading "Review process" in `CONTRIBUTING.md`, the contributing guide of the Anthropic SDK for Rust.